**Q: What is Claude Ship?**

Claude Ship is a product that Anthropic introduced in beta on November 23, 2026. It handles the work that follows opening a pull request (PR): it reviews the PR, fixes it, and decides what is ready to merge. That decision follows policies that each team sets for itself. Control stays with the team on two points in particular, namely where Claude Ship runs and which changes still need a person. The idea is that a developer can open a pull request and return to building while Claude reviews it, repairs it, and approves it if the team's policy allows.